Fixing a failing Claude setting and marking a security control as handled are two actions that no Security posture integration performs. The feature only reports on settings, so an organization's configuration stays as it is after an evaluation. Marking a control means saving an attestation, a statement by a person with permission to attest, and that happens on the page in claude.ai. What remains for automated tools is retrieving recorded changes, current results, and existing attestations, which they do through the Compliance API.